Following an upgrade from Claude Opus 4.5 to Claude Opus 4.6, a data-cleaning agent no longer reasons between its database queries. Nothing else changed: the request still sets a fixed reasoning allowance and still sends the same beta, and the Claude API reports no error.

The beta is `interleaved-thinking-2025-05-14`, which lets extended thinking (thinking type `"enabled"` with `budget_tokens`) interleave, meaning think between tool calls. On Claude Opus 4.6 it has no effect, and the Claude API ignores it. Only adaptive thinking interleaves on that model.

The team should move the agent from `budget_tokens` to adaptive thinking and effort; extended thinking is deprecated on Opus 4.6 anyway. The beta is equally inert on models that reject `"enabled"`, where adaptive thinking interleaves with no beta at all.